`stream.Current()` yields one item of a batch's output when the Anthropic Go SDK reads Claude Message Batches API results through `client.Messages.Batches.ResultsStreaming`. The item has two parts: `CustomID`, which names the original request, and `Result`, which holds the outcome. Results arrive in any order, so `CustomID` is the key and the item's position must never be used for matching.

```go
for stream.Next() {
    result := stream.Current()
    outcome := result.Result.AsAny()
    fmt.Printf("%s -> %T\n", result.CustomID, outcome)
}
```